`Anthropic` is the NuGet package name of the Anthropic C# SDK, and its listing is at https://www.nuget.org/packages/Anthropic. This command adds it to a project:

```bash
dotnet add package Anthropic
```

The name refers to the official SDK for the Claude API as of version 10+. Versions 3.X and below under the same name were the community-built tryAGI SDK, which has moved to `tryAGI.Anthropic`. A project that needs to keep that former client should update its package reference to `tryAGI.Anthropic`.